**Tracing a config toggle to its SDK options in the guided demo**

Flipping a switch in the `config.py` of the Agent SDK workshop's guided demo changes the `ClaudeAgentOptions` that the Python agent runs with. For instance, the toggle below populates the `agents` option with sub-agent definitions:

```python
ENABLE_SUBAGENTS = True
```

Each toggle has one matching block of code, and according to the workshop, the Claude Agent SDK options set in those blocks are all the API surface that production agents need. To find the blocks, open `agent.py` and read `build_options()` from top to bottom.